**Right after we filled in `allow_cidrs` on our Claude apps gateway, requests through our proxy began failing with 403, and the audit reason says `xff_unparseable`. What is that telling me?**

Your trusted proxy is sending an `X-Forwarded-For` entry that isn't an IP address, so the gateway can't determine the real client. What happens next depends on `access_control`. When `allow_cidrs` or `deny_cidrs` applies to the request, the gateway refuses it with `403` and records `xff_unparseable` as the audit reason.

When neither list applies, the request is served, and the proxy's own address stands in as the client IP for per-IP rate limits and audit. The bad header may therefore predate your change. The gateway logs a warning about it once, naming what to check, so start from that log line.